Part 0 is the opening stage of the professor interview in the legal-clinic cold-start-interview skill, the law school clinic setup in Anthropic's claude-for-legal repository. The skill tells Claude to start there and gives Part 0 a fixed order of three steps: first a check that the user holds the supervising-attorney role, then ethical preconditions, and last the availability of integrations.